**Walk me through a session's memory lifecycle on my own worker**

*First time self-hosting. What does the worker actually do with attached memory stores, start to finish?*

For a Claude Managed Agents (beta) session in a self-hosted sandbox, there are four stages:

1. The worker downloads each store to its `mount_path` under `/mnt/memory/`. A store named "User Preferences" lands at `/mnt/memory/user-preferences/`.
2. It opens those directories to the same file tools the agent uses in its working directory.
3. After tool calls, it syncs whenever the sync interval (15 seconds by default) has elapsed.
4. It runs a final sync and then removes the directories it created.

The directory matches the one cloud sessions use, and the session's system prompt describes it to the agent.